# Code review: a shell profile for a Mac that runs Claude Code

A developer on macOS submitted this profile along with an upgrade to Claude Code 2.1.314 (October 30, 2026).

```sh
export FORCE_HYPERLINK=false
alias which='echo custom'
```

**Line 1.** This does what it appears to do as of 2.1.314, which changed `FORCE_HYPERLINK=false` to turn hyperlinks off. Before that change the same value turned them on. The values `no` and `off` were changed along with `false`.

**Line 2.** Don't expect Claude's commands to see this alias. The release changed the Bash tool's shell to clear any `which` alias or function that it inherits, and to stop handing exported `which` and `unsetenv` functions to commands. Inside the Bash tool, `which` is the system command or the zsh builtin.

**Your note about `git grep`.** You asked whether anything changed for repositories holding files that aren't valid UTF-8. On macOS, 2.1.314 switched `git grep` to the C locale in most commands that Claude runs. The purpose was to avoid a reported memory leak in macOS's regex library on such files. The wording is "most" commands, not all of them.

**Your plan to add `CLAUDE_CODE_DISABLE_CFC_PROMPT`.** You use the VS Code extension, so note what the variable gained there. As of 2.1.314 it also stops the extension from adding the Claude in Chrome instructions to a session's messages. It doesn't remove the browser tools, which remain available.